**When `client.beta.agents.create` and `client.beta.environments.create` belong in Ruby code**

`client.beta.agents.create` and `client.beta.environments.create` make Claude Managed Agents agents and environments directly from Ruby. They are meant for cases where the resources must be provisioned programmatically. Outside such cases, the recommendation is to define both as version-controlled files and sync them with the `ant apply` CLI command. Where in-code creation is needed in production, the create call goes in setup and not in the request path.